"Replace your own CA" and the correction of a wrong MCP tunnel domain or ID are two procedures for the Claude Enterprise MCP tunnel stack, and each includes a sync. On Argo CD with your own certificate authority (CA), those are the syncs to run in full with `setup.skip: false`, so that the setup component runs. A new CA goes with the sync in the replacement procedure. A new tunnel ID or domain goes with the sync that makes the correction. Return the value to `true` once the sync is done.